Error handling for Claude API tools has a specific audience, which is Claude itself. The recommended approach is graceful: when a tool call hits an error, the application returns a message with enough information for Claude to adapt. If a `get_weather` tool cannot resolve "Springfield" to one place, a reply such as "Several cities match Springfield; include the state" identifies the problem and points to a fix. A bare "error" gives Claude nothing to adjust.